**Q: If I join the Trusted Tester Program, does that change whether my Claude conversations get used for training?**

It counts as a yes. Anthropic gives joining its Trusted Tester Program as an example of explicitly opting in to training. For consumer users, meaning Claude Free, Pro and Max accounts and Claude Code used from those accounts, an explicit opt-in is one of the conditions under which Anthropic will use chats and coding sessions, including to improve its models. It is listed as its own condition, alongside two others: choosing to allow your chats and coding sessions to improve Claude, and having a conversation flagged for safety review.